# Choosing numbers for on-demand compaction: a planning exercise

Suppose a Python support bot on Claude Opus 5.6 will use the Claude API's on-demand compaction beta (`compact-2026-09-04`), where the application requests a summary with `compaction={"type": "summarize"}` at a moment it picks. Three values need to be settled before launch.

**What to measure.** After every turn, the bot estimates the conversation's size from the last response:

```python
conversation_tokens = response.usage.input_tokens + response.usage.output_tokens
```

Output is included because the reply becomes part of the next request. A turn that used 1,700 input tokens and 450 output tokens counts as 2,150. (With prompt caching, `cache_read_input_tokens` and `cache_creation_input_tokens` are added too.)

**When to trigger.** Anthropic's sample loop compacts once that total passes 2,000 and another turn is still to come, so 2,150 would trigger it. That figure is low on purpose, to make a short conversation compact. A production limit belongs near the real input budget and below the model's context window. The compaction request carries the whole conversation, which must still fit in the window, so a history that has already outgrown it cannot be rescued this way.

**How much room the summary gets.** The compaction call reuses the model and system prompt of the normal turns, but it needs its own `max_tokens` (`maxTokens` in Java and PHP, `MaxTokens` in C# and Go). That ceiling applies to the full call, counting any thinking done ahead of the summary, and reaching it means no summary is returned.

| Claude Opus 5.6 setting | `max_tokens` for compaction | Streaming |
|---|---|---|
| General minimum | at least 16,000 | not called for by this rule |
| `xhigh` or `max` effort | at least 64,000 | stream the response |

The minimums are this high because Claude Opus 5.6 writes long summaries.